**How long does the demo in the "Building with Claude on Google Cloud" session run, and how far does it get?**

The session description gives thirty minutes. "Building with Claude on Google Cloud" is a session at Code w/ Claude 2026, and it is billed as "a live build from zero to deployed in thirty minutes." So the build starts with nothing written and, according to that description, ends with a deployed application inside that half hour. The work is done live, using Claude and Google Cloud, and the thing being built is a feedback app.